**Q: Our development team keeps exporting CSVs from Givebutter just to answer simple questions. Is there a way to ask Claude about our fundraising data instead?**

A: Yes. The Claude marketplace lists a Givebutter app, under the tagline "Manage your fundraising," that links your Givebutter account to Claude. Once it is connected, your nonprofit's team can work with fundraising data by talking to Claude in ordinary language. The listing sums up the benefit as "no exports, no dashboards, no switching tabs." Instead of downloading a file or opening a report, a staff member types a question about donations or donors into the conversation, and Claude answers it using the connected Givebutter account.